# How to Prepare for a build-guide Interview

The `/legal-clinic:build-guide` skill in the legal-clinic plugin (`anthropics/claude-for-legal`) helps a supervising attorney author a practice-area guide in 5-10 minutes per area. The guide configures how student-facing skills behave. A supervisor can prepare as follows.

1. **Check whether the practice area has intake defaults.** The plugin has generic defaults for Immigration, Housing, Family and Consumer, shared with the `client-intake` skill. Family covers relationship, issue, children, safety, orders and hearings. Consumer covers debt type, contacts, documentation, filings and deadlines. A supervisor in any other area will be asked to describe the intake from scratch.

2. **Plan edits to the intake.** Claude is directed to display the defaults and then capture questions to add, remove or rephrase. It also captures a list of red flags and the good-fit criteria that decide whether the clinic takes a case or refers it out.

3. **Think about the division of labor.** The interview asks for a pedagogy posture, the setting for how much the skills do versus the student. The choices are guide, assist and teach. Guide is the default, and the skill describes it as balanced and the place most clinics start: the skill supplies structure, students supply substance, and the skill gives feedback.

4. **Gather local pointers.** The state and primary court are already under `## Jurisdiction` in the plugin's `CLAUDE.md`, set at cold-start (initial setup). The interview wants a short list of rules and forms specific to the practice area, which student-facing skills should use when drafting or advising. "Family Court self-help center forms and where to find them" is one example the skill gives.